**How to start changing Claude Code with a mod**

A mod is a small TypeScript function that hooks into what Claude Code does. These steps cover choosing a change, getting a mod, and installing it with care.

1. **Pick the change you want.** Anthropic describes mods that rewrite a prompt, mods that block or retry a tool call, and mods that redact secrets from the output of a tool. On the interface side, a mod can add buttons and panes, either to the terminal or to the desktop app.

2. **Consider whether the change concerns `/diff`.** Claude Code's built-in `/diff` is now a mod itself. You can turn it off, or you can replace it.

3. **Ask Claude Code to write the mod.** Describe the behavior that you want and ask for a mod. Claude Code can write it, install it, and hot reload it in your session.

4. **Expect plugin controls to apply.** Mods ship inside plugins, so the plugin controls that you already have cover them too.

5. **Check where a mod comes from before installing it.** There is no sandbox around mods. Anthropic's guidance is to install them only from sources you trust.

As an example, suppose that you want secrets kept out of tool output. Redaction of that kind is one of the uses that Anthropic lists, so you could ask Claude Code to write such a mod and have it installed and hot reloaded in the same session.